An email client drafts smart replies for millions of inboxes. Its infrastructure lead has finished testing a new model and would like to flip one switch at midnight so that every request goes to `claude-opus-5-6` at once.

On the Claude API, heavy traffic should be moved to Claude Opus 5.6 gradually. The starting model makes no difference: the advice is the same from Claude Opus 5.5, from Claude Opus 4.1, or from Claude Sonnet 5.6.

The lead replaces the single switch with a staged rollout, routing a small share of reply drafts to Claude Opus 5.6 and raising that share in steps. Some email threads will change models partway through as a result. When a conversation changes models, the app should keep sending the full history.